Is limiting the sites that Claude searches and fetches still a beta capability? The answer turns on which API the project uses. A Messages API integration gets it with Available status, while a Claude Managed Agents integration gets it with Beta status and must send `managed-agents-2026-04-01`. The capability, set through `allowed_domains` or `blocked_domains` on `web_search` and `web_fetch`, is called web domain restrictions.